Reading or editing a profile other than the active one does not require switching to it first in the `ant` CLI for the Claude API. A profile is a named sign-in record, and the active profile is the one that commands use when they name none. If `default` is active and `other-ws` needs attention, the developer names the target on the `ant profile get` or `ant profile set` line itself. The flag for that is `--profile`, written as `--profile other-ws`.